Customer-owned storage, when combined with a customer-managed key (CMEK) in one Claude Platform workspace, involves two keys with different jobs. Your bucket's key is created with the bucket, at the point where you create the bucket and roles, and it encrypts the bucket. The CMEK is created in your key management service, encrypts your data, and is the one you attach to the workspace. Don't use a single key for both purposes.